**Q: Is there a way to manage which hosts and folders Claude Desktop on 3P can reach? I don't know the right terms.**

Yes. The terms to look for are "egress hosts" on the network side and "workspace folders" on the file side. Claude Desktop on 3P (third-party) has four managed-configuration keys in this area. `allowedEgressHosts` is "Allowed egress hosts" in the app, and `skipWebFetchPreflight` is "Skip WebFetch domain check". For files, `allowedWorkspaceFolders` is "Allowed workspace folders" and `blockReadsOutsideWorkingDirectories` is "Block reads outside working directories".

Every one of them is a Capabilities key that also works with the Admin Console. On versions before 19.28495.0, `allowedEgressHosts` was named `coworkEgressAllowedHosts`.